**Q: After twenty years of taking depos I'd expect a tool to make me run through all the impeachment material. Does this outline treat that as a mandatory block?**

It doesn't. Section IV of the outline template in the `/deposition-prep` skill (litigation-legal plugin, Anthropic's claude-for-legal repository) is labeled "use if needed." It holds prior statements and documents for confronting the witness, and the condition for using them is that the witness contradicts them. If the testimony stays consistent, the material can go unused. The section appears as:

```markdown
## IV. Impeachment material (use if needed)

[Prior statements / documents to confront with, if the witness contradicts]
```